Ping Identity can serve as the identity provider for single sign-on (SSO) to Claude. Claude supports two Ping products for this role, PingOne and PingFederate, and an organization can configure Claude with either one. The SSO configuration applies to Claude Team plans, Claude Enterprise plans, and Console organizations.